Which ID does a Python script pass when managing Claude Enterprise spend limits? It depends on the object being acted on. Viewing, approving, or denying a member's request for more usage takes the increase request ID, through methods under `client.beta.organization.spend_limits.increase_requests`. Inspecting a configured limit or removing an override takes the spend limit ID, through `retrieve` or `delete` on `client.beta.organization.spend_limits`. These two Spend Limits API writes need `write:spend_limits` on an Enterprise Admin API key:

```python
import anthropic

client = anthropic.Anthropic()

client.beta.organization.spend_limits.increase_requests.deny(
    "slir_01AbCdEfGhIjKlMnOpQrSt"
)
client.beta.organization.spend_limits.delete("spl_01RsTuVwXyZaBcDeFgHiJk")
```